A bakery owner wants a short clip and some product pictures for her shop, and she would like Claude to make them from her terminal session. She has no interest in juggling API keys, checking whether a job has finished, or uploading files somewhere.

The `quickdesign` skill, published in the GitHub repository anthropics/claude-plugins-community, addresses this. It teaches Claude to plan and execute AI media generation through the `quickdesign` CLI, a command-line tool. The CLI wraps QuickDesign's hosted models: Seedance 2.0 R2V/I2V, Kling, Sora 2, Nano Banana, GPT Image and video upscale. Because the CLI sits in front of those models, a Claude session can produce videos and images directly from Bash, with no need to manage API keys, polling or storage upload.